**Our "time at limit" number in Claude Enterprise keeps climbing. Isn't that good news, since it shows the caps are working?**

Treat it as a warning sign. Time at limit, shown on the Usage page under Organization settings > Usage, reflects how often members are reaching their spend limits. When it rises, members are getting blocked mid-task. The view is meant as your check on whether the limits you set fit the way people actually work.

You can act without leaving that page. One option is to raise a default limit. The other is to increase the limits of the specific members who reached theirs. Because the view calls out the group or limit type responsible for the most time at limit, start your review there.